Error codes 400, 429 and 529 call for different reactions in Claude structured outputs. A 400 that rejects the schema needs an edit: remove unsupported features and any nonstandard keyword that the error names. Most SDK helpers can transform a schema that uses unsupported constraints. A 429 or 529 returned before Claude runs can arise while the Claude API compiles a JSON output schema, and the response to it is to retry later.